**The study I want is a GEO SuperSeries. I figure I have to track down each sub-study myself and feed them to `sra_geo_fetch.py` one by one. Correct?**

No, that manual work isn't needed. A GEO SuperSeries is a series that contains multiple SubSeries, and the `sra_geo_fetch.py` script in the bio-research plugin's nextflow-development skill handles it automatically. According to the skill's GEO/SRA data acquisition reference, the tool first detects that the GEO ID is a SuperSeries. It then finds the BioProject accession linked to that ID and fetches all SRA runs from the BioProject.

You supply the SuperSeries accession like any other GEO ID. GSE110004 is a SuperSeries, for example, and it is queried this way:

```bash
python scripts/sra_geo_fetch.py info GSE110004
```